**Admin here, still learning how these pieces fit together. Our organization has a Claude in Chrome policy. When someone uses Claude in Chrome tools from the Code tab of the Claude desktop app, does that policy cover them?**

It does as of Claude Code 2.1.321. That release changed Claude in Chrome tools that are provided by an app running Claude Code so that they follow your organization's Claude in Chrome policy. The Claude desktop app's Code tab is the example the changelog gives of such an app, so the setup you describe is covered.